Four responsibilities are split among four components when the Zoom plugin for Claude designs an app that creates meetings, takes webhooks and refreshes OAuth tokens. Caching access tokens centrally and locking refreshes is the work of `TokenBroker`. REST calls that draw on that broker sit in `MeetingService`. Checking signatures, handling URL validation and queuing incoming events happen in `WebhookIngress`. Finally, applying those events to meeting state is done by `ProjectionWorker`. The plugin's orchestration guide defines this component design.